**Q: From experience, I'd bet the model wasn't the hard part of Adalat AI's WhatsApp chatbot, and the plumbing around it was. Right?**

Right, according to CTO Arghya Bhattacharya, who said: "The biggest implementation challenge wasn't actually Claude." Adalat AI implemented the Claude API integration for the chatbot in 2 days and had the first working prototype operational within 1 week. Bhattacharya located the difficulty in the surrounding infrastructure: integrating with India's fragmented court data systems, handling the WhatsApp Business API, managing multilingual flows, and building the case identification layer that sits upstream of the LLM (large language model). In Anthropic's case study he added that Claude was the part that "just worked."